The developer of a math tutoring app has moved to Claude Fable 5.2. Some student questions are quick definitions and others are multi-step proofs. She is hunting for a switch that turns the model's reasoning off for the easy ones, and has started writing prompts that plead for shorter deliberation.

No such off switch exists here. On Claude Fable 5.2 and Claude Mythos 5.2, adaptive thinking is always on, so it is active for the definitions as well as the proofs.

What she can adjust is depth. The effort parameter on the Claude API controls how deeply Claude Fable 5.2 and Claude Mythos 5.2 think. Her app can sort incoming questions and set a lower effort for simple lookups and a higher effort for proofs, in place of the prompt-based workaround.